Code already sending `managed-agents-2026-04-01` to Claude Managed Agents had the right beta header for two features that entered beta on May 6, 2026. That value is the standard header for Anthropic's managed agent harness, in use since the harness launched in beta on April 8, 2026. The features it covered from May 6 were multiagent orchestration and Outcomes.